One member tool per computer action, all declared by a single entry in `tools[]` that has no name: this arrangement is what Anthropic calls a toolset. Requests that use it for computer use can omit the `anthropic-beta` header, whereas earlier dated versions of the computer tool keep their beta headers. The README of the Anthropic Computer Use Demo identifies this arrangement as the most recent tool shape, `computer_toolset_20260801`.